The finance manager of a furniture importer owes a foreign supplier a payment on a fixed date. She wants today's exchange rate, the rate for that payment date, and a view of how forward pricing runs over longer periods.

LSEG's LFA MCP Server, used by the LSEG Financial Analytics Plugin, splits this across three tools. Two are in the FX Pricing category, `~~fx-pricing`. The first, `fx_spot_price`, prices ISO currency pairs and returns mid, bid and ask rates. The second, `fx_forward_price`, prices forwards at specific tenors (time periods) or dates and returns forward points, outright rates and carry, which suits her dated payment. The wider view comes from a separate tool, `fx_forward_curve`, in the `~~fx-curves` category. It works in order: list the FX forward point curves, then calculate forward points across all standard tenors.